**Q: I've written plenty of internal docs, and my habit is to explain everything from scratch. How do I decide what to cut when the reader is Claude?**

A: Start from the default assumption set by the skill-creator skill in Anthropic's financial-services repository: "Claude is already very smart." From there, it says to add only context that Claude doesn't already have. It gives two questions for challenging each piece of information: "Does Claude really need this explanation?" and "Does this paragraph justify its token cost?" Where you have a choice of form, the skill-creator skill prefers concise examples over verbose explanations.